**Mapping who holds which role**

For an onboarding portal at a construction firm, Dani wants a screen that shows organizations, their users, roles and role permissions. She is deciding how much paging code to write and which failure text to alert on.

All four lists in the Claude Compliance API continue with an opaque `page` token, taken from the previous response's `next_page`, instead of `after_id` and `before_id`. The full set of endpoints that work this way covers organizations, users, roles, role permissions, groups, group members, projects, project attachments, local and remote sessions, and session messages. One token-passing helper serves her whole screen, stopping when `has_more` is `false`. If she adds session endpoints later, they stop on a `next_page` of `null`.

A malformed token produces a 400 `invalid_request_error`, and its message is specific to the endpoint. Her alert should therefore match the status code and `error.type` and not one fixed sentence.